**Our tool-building helper adds `defer_loading` and `cache_control` to every entry in `tools`. Do I need to special-case the advisor so it skips them?**

You don't. The advisor tool in the Messages API (beta, `type` `"advisor_20260301"`), which lets the executor model consult a stronger advisor model, accepts the generic properties that any tool definition can carry. There are four: `cache_control`, `allowed_callers`, `defer_loading` and `strict`, the last of which belongs to structured outputs. They sit alongside the advisor's own parameters: the required `type`, `name` and `model`, and the optional `max_uses`, `max_tokens` and `caching`.

Keep `cache_control` and `caching` apart in your helper. The first is the generic property, while `caching` is the advisor-specific on/off switch for caching the advisor's own transcript.